A database administrator is asked to let an agent work with an inventory system. He dislikes the idea of handing it a password and asks whether it can do the job without ever seeing one.

Claude Managed Agents, Anthropic's suite of APIs for building and deploying production-grade agents, is arranged for that. Credentials, meaning passwords and access keys, are held in a separate vault, so the agent never sees them.

Anthropic describes a second separation as well. The agent loop runs on a separate server from the sandbox, which is the isolated environment where the work happens. The administrator is therefore looking at three distinct places: the server that runs the loop, the sandbox, and the vault that holds the credentials the agent needs. Anthropic presents these as limits that sit outside the model and apply to what the agent does.